**A stop command that declines to touch a process**

Martin, a systems administrator, is helping a colleague whose Claude Code agent view (the research-preview list of background sessions) says the background service did not respond. He runs `claude daemon stop --any --keep-workers` to stop the supervisor, the process that runs those sessions, and the output contains `could not be verified as the daemon, so it was not signalled`. He's tempted to kill the process ID straight away.

This message can appear on any platform and means the old process wasn't stopped. First he finds out which program has that process ID. If it's the user's own Claude Code supervisor, he stops it. If it's any other program, he leaves it alone. Then he deletes `~/.claude/daemon.lock` and starts a new supervisor:

```bash
claude agents
```